In the Claude Messages API, a `search_result` block (developer content that Claude can cite) has two valid locations. It can sit inside a tool result, where a custom tool has fetched the content at runtime; this is the basis for dynamic RAG (Retrieval-Augmented Generation) applications. It can also sit directly in a user message as top-level content, which suits material that was pre-fetched or cached. The second location is specific to the Messages API, since Managed Agents accepts these blocks only in tool results.